Specter's listing in the Claude marketplace names three uses for the plugin: "Find your next investment, identify promising hires, or build a targeted prospect list." Specter is a company discovery and research plugin that brings its proprietary data and live signals about companies, founders and investors into Claude, and the listing presents these three goals as what that research is for.